"Retrieve a local session" is a GET endpoint in the Sessions group of the Claude Compliance API. It returns one local session, which the caller identifies by putting its ID in the `local_session_id` path parameter:

```
GET /v1/compliance/apps/sessions/local/{local_session_id}
```

It differs from the endpoint at the same path without an ID, which lists local sessions, and from the path ending in `/messages`, which reads the session's transcript.